**After adding `is_error` handling to my Python Claude agent, should I `break` or skip the history update on turns where something failed?**

Neither. Error handling changes how you fill the results list and nothing else in a manual loop. The condition is still `response.stop_reason == "tool_use"`. Failed `tool_result` blocks (those with `"is_error": True`) and successful ones share one `tool_results` list. You append Claude's turn, append that list as one user message, and call the API again:

```python
while response.stop_reason == "tool_use":
    tool_results = []
    # Run each tool_use block; append success or error results to tool_results.

    messages.append({"role": "assistant", "content": response.content})
    messages.append({"role": "user", "content": tool_results})

    response = client.messages.create(
        model="claude-opus-5-6",
        max_tokens=1024,
        tools=tools,
        messages=messages,
    )
```

That follow-up request is how Claude receives the error text.